# How to let a computer follow the Enterprise Admin Console while developers keep an API key

This procedure is for admins who manage Claude Code in the terminal from the Enterprise Admin Console, keep managed settings (the settings that the admin deploys to each computer), and have developers who need `ANTHROPIC_API_KEY`, `ANTHROPIC_AUTH_TOKEN`, or `apiKeyHelper`. It uses the `allowedAdminConsoleOrgUUIDs` setting, which works from Claude Code 2.1.336 onward. An older version skips the setting, and the computer then ignores your console.

1. Turn on sign-in from Claude Code for your organization.
2. Open **Organization settings > Organization and access** and copy the **Organization ID**. The **Parent organization ID** is the wrong value.
3. Put the ID in the managed settings as an array:

```json
{
  "allowedAdminConsoleOrgUUIDs": ["xxxxxxxx-xxxx-xxxx-xxxx-xxxxxxxxxxxx"]
}
```

4. Delete `forceLoginOrgUUID` if it's present. As long as it's set, Claude Code pays no attention to `allowedAdminConsoleOrgUUIDs`.
5. Delete `forceLoginMethod` too. Its value doesn't matter: any setting of it stops Claude Code from starting a session that has an Anthropic API key.
6. On computers that also run Claude Desktop on your provider, set `parentSettingsBehavior` to `"merge"`. If you leave this out, Claude Code ignores the settings that Claude Desktop hands to its sessions, and the sandbox for Code sessions is one of them.
7. Ask a developer on one of these computers to sign in and run `/status` in Claude Code. The setup works when the **Setting sources** row lists `Enterprise managed settings (remote)`.